A release manager's pipeline postpones a deployment step in Claude Code until someone signs off, then resumes the session the next morning. He looks for the deployment in the morning's traces and cannot find it.

The step was postponed by a `PreToolUse` hook that deferred the tool call. In Claude Code's beta tracing, a deferral makes Claude Code save the trace context of the turn that deferred the call. When the session is resumed and the tool re-runs, the tool's spans join that earlier turn's trace.

He should open the previous day's trace and look under that turn's `claude_code.interaction` span, the root span that the user prompt opened. The re-run tool's spans appear there as children. Tracing is enabled with `CLAUDE_CODE_ENABLE_TELEMETRY=1`, `CLAUDE_CODE_ENHANCED_TELEMETRY_BETA=1`, and `OTEL_TRACES_EXPORTER`.